A data engineer added three readable locations to his project's Claude Code config: a network share, a pattern with an asterisk in the middle, and a folder inside a directory that IT blocked. None of the three takes effect for Claude's shell commands.

All three are `allowRead` entries that Claude Code v2.1.285 or later ignores in a repository's `.claude/settings.json` or `.claude/settings.local.json` when managed settings restrict repositories. That restriction on Bash sandboxing applies once managed settings set `sandbox.enabled` to `true` and either `sandbox.network.allowManagedDomainsOnly` is `true` or `sandbox.allowUnsandboxedCommands` is `false`.

The ignored `allowRead` entries are:

- Network paths
- Paths with a wildcard other than a trailing `/**`
- Paths at or under a path denied in managed settings, `--settings` or user settings

An ignored entry that the repository needs belongs in managed settings.